**Q: Install steps for Anthropic's Operations plugin?**

Two commands, run in order. First add Anthropic's anthropics/knowledge-work-plugins repository as a plugin marketplace, then install the Operations plugin from it:

```bash
claude plugin marketplace add anthropics/knowledge-work-plugins
claude plugin install operations@knowledge-work-plugins
```

In the second command, `operations` is the plugin's name and `knowledge-work-plugins` is the marketplace it comes from. The Operations plugin is a business operations plugin built primarily for Cowork, Anthropic's agentic desktop application, and it also works in Claude Code. No integrations are required after installation, because every command and skill in it works standalone.